A freelance web developer has three automations for Claude Code: one that her client's whole team should get, one she wants in everything she works on, and an experiment she does not want to commit. Where does each belong?

Hooks, the commands Claude Code runs automatically on session events, live in JSON settings files at three levels:

- Project level: `.claude/settings.json` within the repository, which makes the hooks shareable with a team.
- User level: `~/.claude/settings.json`, which applies across all her projects.
- Local project level: `.claude/settings.local.json`, for personal configuration that is not meant to be committed.

The team's hook therefore goes in the first file, her general one in the second, and the experiment in the third. Project-level settings take precedence over user-level settings. For organizational control, enterprise-managed policy settings are also available.